**claude.ai/move-claude-science**

The page at claude.ai/move-claude-science is where members pick which work from the standalone Claude Science app gets added to Claude. It has to be opened on the computer where the app was used. The selection can include work done under a different organization or account, such as an individual plan someone had before joining their team's plan, provided that work is stored on the same computer. One limit applies: work from some organizations can't be added to another organization.